**Browsing a large Claude API response in the terminal**

A long response is easier to inspect when its nodes can be folded and searched. The `ant` CLI provides a terminal interface for this: press the arrow keys to open or close nodes, type `/` to start a search, and press `q` to leave. This view is called the interactive explorer. To request it by name, set the output format to `explore`, as in `ant models list --format explore`.